# Troubleshooting: ant ignores the profile you signed in under

**Symptom.** You signed in to the Claude API with `ant auth login --profile other-ws`, which stores the sign-in under a named profile. Commands still act with some other credential, and `ant` writes a note on stderr about which credential the requests use.

**Diagnosis.** Run the status command:

```bash
ant auth status
```

Its output names the credential source that the `ant` CLI chose, which is one of API key environment variable, OAuth sign-in, federation, Google Cloud, or profile. It also shows the active profile (the one used when a command names none), the workspace that the active token is scoped to, and the configuration directory paths. Look for the rows marked `(active)`: they identify the credential source and the workspace that won.

**Likely cause.** The shell has `ANTHROPIC_API_KEY` or `ANTHROPIC_AUTH_TOKEN` set. Either variable outranks the active profile, and it also outranks a profile selected through `ANTHROPIC_PROFILE`. The following command therefore still sends the environment credential while one of them is set:

```bash
ANTHROPIC_PROFILE=other-ws ant models list
```

**Fix.** Update to the latest version of `ant` and select the profile with the flag:

```bash
ant --profile other-ws models list
```

In the latest version, a request made with `--profile` disregards both `ANTHROPIC_API_KEY` and `ANTHROPIC_AUTH_TOKEN`, and it drops any `Authorization` or `X-Api-Key` line found in `ANTHROPIC_CUSTOM_HEADERS`. This rule holds unless you pipe a key or token to the command.

**A trap when automating the check.** `ant auth status` describes the configuration and is not a health check. Don't write scripts that branch on its exit status.